**What's the takeaway from Anthropic's piece on those three YC startups using Claude Code?**

The November 17, 2025 article on HumanLayer, Ambral and Vulcan Technologies concluded that the traditional barriers to building software are giving way to new competitive advantages. The barriers it named were technical expertise, team size and development time. The advantages were clear thinking, structured problem decomposition and the ability to collaborate effectively with AI. Anthropic pointed to each company as an illustration: HumanLayer pivoted and scaled while codifying context engineering practices, Ambral is tackling customer success with a lean founding team, and Vulcan won government contracts as non-engineers.